**RBAC groups and roles in the Anthropic Python SDK**

The Anthropic Python SDK places an organization's RBAC (role-based access control) groups and roles in its beta namespace, `client.beta.organization`. Plugins, plugin marketplaces and Academy enrollments sit in the same namespace. All of these beta methods call endpoints that begin with `/v1/organizations/`, and each `list` method among them returns its items in a `SyncPageCursor`.

Groups are the writable half of the pair. Two methods address the collection at /v1/organizations/rbac_groups. `client.beta.organization.rbac_groups.create(**params)` sends a POST and returns the new `BetaRBACGroup`, and `rbac_groups.list(**params)` sends a GET and returns `SyncPageCursor[BetaRBACGroup]`.

Three more methods address one group at /v1/organizations/rbac_groups/{rbac_group_id}. Reading it is a GET through `retrieve(rbac_group_id)`, and changing it is a POST through `update(rbac_group_id, **params)`. Each gives back a `BetaRBACGroup`. Removing it is a DELETE through `delete(rbac_group_id)`, whose result has its own type, `BetaDeletedRBACGroup`.

Roles can only be read. `client.beta.organization.rbac_roles.retrieve(rbac_role_id)` calls GET /v1/organizations/rbac_roles/{rbac_role_id} and returns a `BetaRBACRole`. `rbac_roles.list(**params)` calls GET /v1/organizations/rbac_roles and returns `SyncPageCursor[BetaRBACRole]`. The SDK lists no method that creates, updates or deletes a role.

| Operation | `rbac_groups` | `rbac_roles` |
|---|---|---|
| create | yes | not listed |
| retrieve | yes | yes |
| update | yes | not listed |
| list | yes | yes |
| delete | yes | not listed |